**Q: Our agent on an older Opus model fails most of its tasks. How does an upgrade affect cost in that situation?**

The pass rate drives it. Failed attempts still bill their tokens, so when an older Claude model mostly fails, every solved task carries the cost of the failures around it. Solving more tasks brings the cost per solved task down.

Anthropic's Terminal-Bench 3 results illustrate this. On that benchmark, an agent handles one written task alone and tests check the outcome. At `high` effort, Claude Opus 4.8 solved 15% of tasks at $63 USD per solved task. Claude Opus 5, also at `high`, solved 41% at $28 USD per solved task, which is a 56% saving.